**Q: We send Claude Code through our company's LLM gateway, and `/fast` just says "Fast mode is currently unavailable." Normal requests work fine. Why?**

Before offering fast mode on the Anthropic API, Claude Code checks whether your organization has it, using a request to `api.anthropic.com`. Behind a gateway, that message can mean the availability check was never sent and no earlier successful check is cached. Two configurations lead there:

* `ANTHROPIC_BASE_URL` points at your gateway, and `ANTHROPIC_API_KEY` holds a gateway-issued key that isn't in the format of an Anthropic API key.
* `CLAUDE_CODE_DISABLE_NONESSENTIAL_TRAFFIC` is set, which makes Claude Code skip the check.

Look at your environment for either one. In both configurations, setting `CLAUDE_CODE_SKIP_FAST_MODE_NETWORK_ERRORS=1` restores fast mode.